Only some of a ski resort's snow-report jobs are failing. All of them call the Claude API on a version older than `2026-10-21`, all target a Claude 4.7 or later model, yet just the playful social-media captions return a 400 error. The plain lift-status updates go through.

The difference is the `temperature` value. On API versions before `2026-10-21`, the 400 error for `temperature`, `top_p` and `top_k` needs two conditions at once: the value is non-default, and the request targets a Claude 4.7 or later model or Claude Mythos Preview. The caption job meets both because it sets a custom `temperature`, while the status job leaves the value at its default. API version `2026-10-21` is broader, since it removed the three parameters altogether. The developer omits `temperature` from both jobs and describes the playful tone in the caption prompt, as Anthropic recommends.